Someone who granted Claude for Android an app permission, such as location, can revise that choice whenever they like. Picking "Don't allow" takes the permission away, and switching between "Ask every time" and "Allow only while using the app" changes how access works. These choices appear after opening an item in the **Allowed** or **Not allowed** list, found in the device settings under Settings > Apps > Claude > Permissions.